On Amazon Bedrock, Claude Managed Agents memory stores (beta) follow their own rules for headers and access. Memory store requests carry `managed-agents-2026-04-01`, and you must not send `agent-memory-2026-07-22`, the header that memory store calls use on the other platforms. The agent gets to a store through memory tools that the service runs; no directory is mounted in the sandbox for it. For setup steps, follow AWS's documentation.